The curl example for List Session Resources on Google Cloud (Anthropic managed) authenticates with a bearer token printed by `gcloud auth application-default print-access-token`. The beta endpoint lists a Managed Agents session's resources, and the request also sends the version `2026-10-21` and the beta value `managed-agents-2026-04-01`:

```bash
curl https://claude.googleapis.com/v1/projects/$ANTHROPIC_GOOGLE_CLOUD_PROJECT/locations/global/workspaces/$ANTHROPIC_GOOGLE_CLOUD_WORKSPACE_ID/invoke/v1/sessions/$SESSION_ID/resources \
    -H 'anthropic-version: 2026-10-21' \
    -H 'anthropic-beta: managed-agents-2026-04-01' \
    -H "Authorization: Bearer $(gcloud auth application-default print-access-token)"
```